**Q: While stopping our old beta MCP tunnel on Kubernetes, this wait ran out its 330 seconds. Should I just rerun everything?**

```bash
kubectl -n mcp-tunnel wait --for=delete pod --timeout=330s \
  -l app.kubernetes.io/instance=mcp-tunnel,app.kubernetes.io/component=gateway &&
  helm uninstall mcp-tunnel -n mcp-tunnel
```

Look at the pods first. When that wait times out during the replacement of a Claude Enterprise tunnel marked "This is a beta tunnel," check for a stuck pod:

```bash
kubectl -n mcp-tunnel get pods
```

Run the stop commands again (the scale to zero replicas and the wait) only after that check. Because of the `&&`, the failed wait also means that `helm uninstall` didn't run. Use the old install's own name, `mcp-tunnel` by default, and not `mcp-tunnel-3`, which belongs to the new install.